The worker token signing key of self-hosted Claude Managed Agents lives in the database, in the `store_config` table under `worker_token_key`. A restore therefore brings back the key from backup time. If you replaced the key since then, delete the restored one, and the server creates a new key when it starts. On Kubernetes, connect to `<database>` as `<role>`, both taken from your connection string, and run:

```sql
DELETE FROM store_config WHERE key = 'worker_token_key';
```